**Requests succeed in both of our customer workspaces, so retention must be configured right. Correct?**

Success doesn't prove that, because a wrong data retention setting on a Claude workspace returns no error. An organization admin has to look at the Data retention page in the Claude Console (platform.claude.com/data-controls/retention). If a dropdown menu appears at the top of the page, the admin selects each workspace there in turn.

The workspace for end customers who aren't eligible for zero data retention (ZDR) should show standard (30-day) data retention. The workspace for eligible end customers should not. This check applies on the Claude API, Claude Platform on AWS, and Claude Models on Google Cloud (Anthropic managed), before you move eligible traffic.